After an acquisition, a veterinary booking company ends up with two AWS accounts, and each one has its own Claude Platform on AWS organization. The finance analyst, signed in to the Claude Console at `platform.claude.com` for the first organization, hunts through the sidebar for a menu that would flip her view to the second one's costs.

No such menu exists. For Claude Platform on AWS, the Anthropic-operated platform reached through an AWS account, the Claude Console does not support switching between organizations. Console access is federated through AWS IAM, so the route to another organization runs back through AWS.

She signs out of the Claude Console first. Next she reauthenticates through the AWS Console, this time with the IAM role that belongs to the second organization's AWS account. To return to the first organization later, she repeats both steps with the first account's role.